`APIKey` and `UserID` show how initialisms are written in new hand-written public names, parameters and options of the `ant` CLI: in capitals, in both PascalCase and camelCase, except where the initialism starts a camelCase name. `GitLab` shows the rule for a product name that isn't an initialism, which keeps its own capitals. Reviewers report a word in the wrong case as Important, but skip names that override or implement an existing one and options that are the same on another client. The rule is set out in REVIEW.md of anthropics/anthropic-cli.